**Worked example: adding one MCP scope to a Keycloak realm**

Suppose a Keycloak realm accepts workload authorization grants from a self-hosted Claude Managed Agents deployment, and its MCP server gains a scope for reading tickets. The first setup is already finished, two agents need the new scope, and the MCP server introspects tokens, meaning that it asks Keycloak about them.

The administrator begins with a realm role for the scope. This role contains no other role, and it stays outside the default roles and outside all groups.

Next comes a client scope named exactly like the MCP server's scope, configured on three tabs:

- **Settings:** **Include in token scope** is turned on.
- **Mappers:** an **Audience** mapper carries the MCP server's URL in **Included Custom Audience**.
- **Scope:** the new role is assigned. Without a role here, every agent would receive the scope.

Introspection adds one more item. The realm has a second client for this purpose, with **Client authentication** enabled and **Standard Token Exchange** disabled. The client scope gets another **Audience** mapper, and this one names the introspection client in **Included Client Audience**. A realm whose MCP server does not introspect tokens needs neither that client nor that mapper.

The administrator then attaches the client scope to the deployment's client, choosing optional.

Since this scope arrived after the first setup, a final step applies. The two agents already have Keycloak users, so the administrator assigns the new role to both and runs the role removal test. That test takes a single role away from a test agent's user, calls a tool that needs it, and expects `did not accept` in the session's deployment log.